`PreToolUse`, `PostToolUse`, `PostToolUseFailure`, `PermissionRequest`, and `PermissionDenied` are Claude Code hook events whose `matcher` filters on the tool name. Claude Code compares the matcher with the `tool_name` field of the JSON input it sends to the hook. Typical values are `Bash`, `Edit|Write`, and `mcp__.*`. The configuration below runs a linting script only when Claude writes or edits a file.

```json
{
  "hooks": {
    "PostToolUse": [
      {
        "matcher": "Edit|Write",
        "hooks": [
          {
            "type": "command",
            "command": "/path/to/lint-check.sh"
          }
        ]
      }
    ]
  }
}
```